`claude auto-mode reset` returns Claude Code's auto mode classifier to its built-in defaults by removing the `autoMode` section from your user settings file, `~/.claude/settings.json`. It first summarizes what will be removed and asks `Reset auto mode configuration to defaults?`; passing `--yes` skips that confirmation. No other settings are touched, so `autoMode` rules from managed settings or the `--settings` flag continue to apply.

```bash
claude auto-mode reset
```